**Build Once AI Pages: what the plugin is and what it contains**

Build Once AI Pages is a plugin listed in the Claude marketplace. Its purpose, in the words of its listing, is to "Publish and host web pages from your AI." The listing says that a single step places either an HTML page or a small static site on the web at an address of its own, where it is ready to share.

The listing's "What's included" list names two components, and each has a separate role.

The first is a connector called Buildonce. A connector is the part of the plugin that links Claude to an outside service, and the listing shows that Buildonce connects to mcp.buildonce.ai.

The second is a skill called publish-and-host. A skill, as the plugin presents it, is a named capability with a description of what it does and when to use it. The description of publish-and-host says that it publishes and hosts a web page made in the current conversation using Build Once AI Pages. The page goes online at its own Build Once address in one step and can then be shared with a link. The description also gives a trigger: the skill is to be used when someone asks to publish.

Taken together, the connector supplies the link to mcp.buildonce.ai, while the skill describes the task of turning a page written during a chat into a hosted page with a shareable link.